**Approval for Monitor WebSocket connections**

The Monitor tool in Claude Code can open a WebSocket for a background watch. Without a `Monitor` allow rule, you're prompted before Claude opens the connection, and the prompt offers no option to skip future prompts for the same host. Auto mode changes who decides: the classifier makes the decision instead of you, unless an ask rule applies.